Enterprise Frontier Safeguards (EFS) can be turned on in most existing Claude Platform workspaces, with three cases set apart. A workspace linked to one customer is governed by the rules for linked workspaces. A workspace on Legacy zero data retention (Legacy ZDR) can't have EFS turned on, so you create a new workspace. The Default Workspace is excluded too. Any other existing workspace can follow the standard steps in the Claude Console or the Admin API.